A part-time bookkeeper for a food-delivery startup is drafting next year's software budget. The founder mentioned that outside companies offer price breaks through the firm's Claude Startups membership, and the bookkeeper needs a name and a figure. The name is the Claude Startup Stack, which was new when Anthropic announced expanded member benefits on October 6, 2026. Through it, Claude Startups members can get up to $45,000 in discounts and credits from partners.

In her spreadsheet the $45,000 belongs as a ceiling, since the stated wording is "up to." It combines discounts and credits, and it comes from partners. It is listed separately from the one-time $1,000 credit for the first-party Claude API, another benefit in the same announcement.